**Smaller skill scanning limits when you use model discovery**

Organizations that use model discovery in Claude Desktop on third-party (3P) have an extra step to keep skill scanning at its 100 KB and 400 KB limits. Before setting `supports1m` to `false` on any entry, they list all the models that they offer in `inferenceModels`. With a gateway, the change can be made there instead. The gateway's model list marks Claude Opus 5.5, Claude Sonnet 5.5, Claude Opus 5.6, and Claude Sonnet 5.6 with `supports_1m: false`, spelled with an underscore, unlike the `inferenceModels` setting.